**Decision Guide: Does the BILL Integration for Claude Fit the Task?**

BILL is available in the Claude marketplace at claude.com/marketplace/plugins/bill, with the tagline "Finance answers, where you are". The questions below help sort tasks that the integration covers from tasks that it does not.

**Is the subject payables, receivables or spend?** BILL's listing names these as the three areas that become visible once BILL is connected to Claude. A task in one of them is a candidate.

**Is the task about looking at data or changing it?** Access is read-only. Work that involves viewing records fits, and work that involves altering them falls outside the integration.

**Can the person already see the data in BILL?** The integration runs as whoever is signed in, and that user's data, access and permissions are the same as in BILL itself. Connecting to Claude does not widen what a user is allowed to see.

**Does the question concern invoices?** Invoices belong to the receivables group of tools, the operations that Claude can call through the connection. There are two in this group, `receivables_list_invoices` and `receivables_get_invoice`.

**Does the question concern budgets or transactions?** These belong to the spend group, which also has two tools. Budgets correspond to `spend_list_budgets`, and transactions correspond to `spend_list_transactions`.

As an illustration, a finance manager who has invoice access in BILL and wants to view invoices through Claude meets each relevant condition: the area is receivables, the task only reads data, and the permission already exists.